**Three names to add to a fixed variable list**

`CLAUDE_CODE_RUNNER_FORWARDER_ORIGIN`, `CLAUDE_RUNNER_API_BASE_URL` and `SESSION_INGRESS_URL` became necessary entries wherever variables are forwarded by a fixed list. The place to check is the wrapper script of a self-hosted runner for Claude Code. On December 7, 2026, release 2.1.339 changed the set of variables that such a script has to hand on, and these three were the ones it named.